**Who does the cutting when `max_characters` is set on the Claude text editor tool, me or Anthropic?**

You do. `max_characters` is an optional key in the tool definition that controls truncation when large files are viewed:

```json
{
  "type": "text_editor_20250728",
  "name": "str_replace_based_edit_tool",
  "max_characters": 10000
}
```

When Claude sends a `view` command, your application reads the file. If you configured the limit, your application also shortens the contents to that length before returning them. With the definition above, a 25,000-character file goes back to Claude cut down to 10,000 characters. Check the tool version as well: the setting is compatible only with `text_editor_20250728` and later versions of the text editor tool.